**Q: I've read that Zoom events are account-wide, so I expect the Meeting SDK and RTMS to flood me with every meeting too. Is that so?**

No, those two are the exceptions. According to the Zoom plugin for Claude, in its guide "Retrieve Meeting Details and Subscribe to Events", both the Zoom Meeting SDK and RTMS are meeting-specific. The Meeting SDK, used for client-side events, delivers only events for the meeting that was joined. RTMS, used for real-time media events, delivers only events and media for a specific meeting. The account-level behavior you read about belongs to webhooks, WebSockets and the Reports API.